inventory-planner is the stock-tracking skill in the Claude Small Business plugin (Pro, Max, Ultra, Team or Enterprise plan required). A skill is a set of instructions Claude follows for one task. This one tracks how fast each item sells, warns the owner before an item runs out, and drafts the reorders. The tools it uses by default are Google Calendar, Intuit QuickBooks, NetSuite, Shopify and Square.